What happens when a scheduled agent run spends up to its limit? In Claude Managed Agents (beta), the session pauses. A scheduled deployment that carries a budget hands its cap to each session it starts, and from then on the session follows the same rules as every other session with a budget. The comparison uses the list cost of that one session, and when that figure reaches the cap, the pause is reported as `budget_reached`.